A learning and development coordinator is supporting a Claude Code rollout with no training budget left this quarter. Several engineers have told her that the short tips in Slack are useful, but they want a course to follow, and she has started drafting slides of her own.

She can point them to "Claude Code in Action," a course on Claude Code, Anthropic's AI coding agent. It is free, and it is available at anthropic.skilljar.com/claude-code-in-action.

The course appears in the links directory of Anthropic's Claude Code communications kit for admins. The coordinator can post the address in the team's `#claude-code` channel, along with the quickstart and install page at code.claude.com/docs/en/quickstart for engineers who haven't set up Claude Code yet.